**Something to press**

Ingrid, a researcher, keeps notes through a Claude Code mod and wants a spot in its pane that triggers her saving code. At the moment she prints the word Save between square brackets as ordinary text, which looks right and does nothing.

The element she needs is `Button`, one of the controls a mod can draw. A `Button` runs the callback given as `onPress`, and its default form already draws the label in brackets, so she types only the word:

```javascript
const noop = () => {}

Button({ key: 'save', label: 'Save', onPress: noop })
```

In this JavaScript, `noop` is an empty placeholder that Ingrid replaces with her own function. The pane shows Save in brackets. Users move between controls with Tab and use the one that has the focus.